**Working out how many session children a self-hosted runner has alive**

A Claude Code session on a self-hosted runner is counted twice in Prometheus: once when its child process spawns and once when that child exits. The exit lands in exactly one category, which is completed, failed or interrupted, so any gap between starts and exits is the set of children still running:

```text
running = sessions_started_total
          - (sessions_completed_total + sessions_failed_total + sessions_interrupted_total)
```

These four series are the runner's session lifecycle counters. Self-hosted environments, where the runner executes Claude Code cloud sessions on hosts you operate, are a public beta for Team and Enterprise plans.